Navy `1E2761`, ice blue `CADCFC` and white `FFFFFF` make up the primary, secondary and accent colors of a slide palette named Midnight Executive. Nine other three-color palettes follow the same pattern: Forest & Moss, Coral Energy, Warm Terracotta, Ocean Gradient, Charcoal Minimal, Teal Trust, Berry & Cream, Sage Calm and Cherry Bold. All ten are meant as inspiration for choosing colors that match a deck's topic, and they are listed in the pptx skill that Anthropic publishes for Claude in the anthropics/skills GitHub repository.